In-Review is one of eight statuses for a Specification Enhancement Proposal (SEP), the primary mechanism for proposing major changes to the Model Context Protocol (MCP). It marks a proposal that is ready for formal review, and the reviewers at this stage are the Core Maintainers. The label stands apart from Draft, which applies to a sponsored proposal whose review is informal.